**Q: I finished clicking through on claude.ai, and then the terminal said `Claude Code can't tell if`… and ended. Did my connector get added or not?**

Claude Code couldn't confirm it, so verify it yourself. Both `Claude Code can't tell if` and `claude.ai didn't say whether` end `claude mcp add --web`, the command that adds a remote MCP server to your claude.ai account as a connector. They share one remedy.

Go to claude.ai/customize/connectors and check that the connector is connected. Then, in an open Claude Code session, run:

```
/reload-plugins
```

That command also reloads connectors. Running `/mcp` afterward shows whether the connector is listed in your session.